Delete RBAC Group Claude Code Managed Settings, an endpoint of the beta Claude Code Managed Settings API for Claude Enterprise organizations, has two effects in a single call. First, it deletes the Claude Code managed settings that belong to the RBAC Group named in the path. Second, it takes that group out of `rbac_group_order`. The call is `DELETE /v1/organizations/claude_code/managed_settings/rbac_groups/{rbac_group_id}`.